A script that Grace wrote adds one network rule per vendor, and after many successful calls it began failing with HTTP 400. Her log shows only the status, so she cannot tell what went wrong.

Create Bundle Domain, the beta Claude API endpoint that adds a rule (a Bundle Domain) to a Claude Tag Bundle, puts a specific code in the response body at `error.details.error_code`, and that is the value Grace should log. If it reads `domain_limit_exceeded`, the Bundle already holds as many Bundle Domains as it can. Only a create returns that code.

Five other codes share status 400 on this endpoint, so the status alone does not prove that the Bundle is full:

- `bundle_attachment_not_supported`
- `bundle_on_call`
- `cmek_not_ruled_out`
- `cmek_operation_unsupported`
- `credential_host_restricted`